The comps-analysis skill, part of the market-researcher plugin in Anthropic's financial-services GitHub repository, includes an Excel formatting checklist for comparable company analyses. The checklist is optional and is meant to be adapted to the user's preferences and templates. Where the user has no preference, it defaults to Times New Roman, with 11pt for data and 12pt for headers. Section headers default to dark blue #17365D with white bold text, column headers to light blue/gray #D9E2F3 with black bold text, and statistics rows to light gray #F2F2F2.